The settings that Ingrid chose for a small pilot are still in place, although half of her furniture company now uses Claude. Nobody has looked at them since launch, and consumption keeps climbing. As Claude Enterprise usage grows, administrators should revisit their governance posture rather than leave the initial choices untouched.

Ingrid's review covers three existing items. Data retention policies determine how long conversations are kept. Audit log cadences concern the audit logs, which track user activity, conversation events and admin changes. Project visibility defaults apply to Projects, the feature that organizes conversations by topic, client or workflow and can be shared with team members. Beyond that review, she configures usage guardrails to manage consumption as the user base expands. Together these steps bring the pilot-era setup in line with the larger organization.